A beekeeping club uses the Claude API to turn handwritten hive-inspection notes into tidy records. Its volunteer developer scores every test note by how many details Claude got wrong, capped at five, and wants the eval report to treat a falling score as progress.

The hillclimb report is rendered from `state.json` (JSON, schema `hillclimb/v2`), whose `metrics` array declares what each example is graded on. This score needs an entry that overrides two defaults:

```json
{ "id": "errors", "kind": "float", "scale": 5, "better": "lower" }
```

`scale` is the upper bound of the raw score range. A `"float"` metric gets 10 unless told otherwise, which does not match a 0–5 score, so 5 is written out. `better` drives the colouring of deltas and starts as `"higher"`, so a mistake count has to say `"lower"`.